Per-session volumes back `/workspace`, the agent's working directory, in self-hosted Claude Managed Agents on Kubernetes and Docker Compose. Every session has one of its own. A sandbox stops when its session is idle, but the volume outlives it, so the next sandbox finds the same files. On Kubernetes, the volume stays until the session ends or passes an idle limit that you set.